It is time for the yearly key refresh at Oskar's engineering firm, and his plan is to create a brand-new encryption key and point the team's Claude workspace at it.

That plan will not work. An Anthropic Workspace's `external_key_id`, the ID of its customer-managed encryption key (CMEK) configuration as described for the `anthropic_beta_workspace` data source in the Anthropic Terraform provider, is write-once. Once a key is attached to a Workspace, it cannot be detached or replaced.

Fresh key material is still possible. Oskar rotates the underlying key on his cloud KMS, the key management service where the key lives, and the Workspace's `external_key_id` stays the same throughout. Nothing about the attachment needs to change on the Anthropic side, because the Workspace keeps referring to the same key configuration.